**Collecting agent sessions for a training library**

An engineering manager at a weather-data company wants a library of real examples showing how staff work with Claude Code and Cowork. So far, people paste excerpts into a wiki when they remember to. A developer is asked to collect the material automatically.

The Compliance API can list the sessions that users run in Claude apps and agents, such as Cowork and Claude Code, and retrieve their transcripts. It requires a Compliance Access Key with the `read:compliance_user_data` scope. A primary owner or organization owner creates this key type (`sk-ant-api01-...`) in claude.ai, on the **API** page under **Organization settings**. The collector lists sessions first and then retrieves the transcripts it wants.

The Compliance API must stay on for complete coverage. For Claude Enterprise organizations, local session transcript content isn't captured while it is off and can't be recovered afterward.